An engineer at an engineering-documentation platform is testing a report built on the Compliance API Activity Feed, where Anthropic's Access Transparency records arrive for the platform's organization. He searches for records about the Sealed Safety Data of clients on Enterprise Frontier Safeguards (EFS), finds none, and suspects a bug in his query.

The query isn't at fault. On Claude Platform, there is currently no Access Transparency record for safety data in a bucket. As a result, the Sealed Safety Data of a platform's EFS customers has no such records, and his search has nothing to return.

He removes that column from the report. The report keeps the records that do reach the feed and traces them to clients through `user_profile_id`, or through the message ID in `resource_details.id` matched against the platform's log.